**Instructions for Claude and the Claude Desktop on 3P export**

**Instructions for Claude**, found at **Settings > Your Claude**, doesn't move when a user of Claude Desktop on third-party (3P) exports data to a zip file and imports it on a new device. The user copies the text over by hand. If the old device runs a version before 19.9903.0, the text is under **Instructions for Claude** in **Settings > Appearance** and **Global instructions** in **Settings > Cowork**.